WideSearch (Wong et al., "WideSearch: Benchmarking Agentic Broad Info-Seeking," arXiv:2508.07999, 2025) is a benchmark of broad web-research tasks. Grading looks at how complete and how accurate a many-row table is. For its Claude Platform guide to optimizing for cost and intelligence, Anthropic ran WideSearch on 200 problems with 3 runs per configuration, on August 1 to 2, 2026.